Sam is on the operations team at an online school and is writing the runbook for a Zoom integration that is about to go live. Two questions remain open: how to keep the app steady when its process restarts, and how to approach moving to a newer library version.

The app is built on Zoom Rivet, and the rivet-sdk skill in the partner-built Zoom plugin (anthropics/knowledge-work-plugins) addresses both in the last step of its lifecycle, operate and upgrade. For restarts, it advises persisting OAuth tokens and state so that restarts are stable. For version upgrades, it advises using a changelog plus TypeDoc workflow.

Sam can write two runbook entries from this. One confirms with the developers that OAuth tokens and state are persisted. The other says that each Rivet upgrade goes through the changelog and TypeDoc.